**Which piece of a Claude Platform MCP tunnel decides where a request ends up? I assumed cloudflared did the routing.**

Routing belongs to the proxy, which is Anthropic's component. cloudflared opens the outbound connection and carries encrypted traffic between the tunnel edge and the proxy. In MCP tunnels (research preview), the proxy has three jobs:

1. It terminates inner TLS, the TLS session between Anthropic's back end and your network that is carried inside the tunnel.
2. It validates that upstream IPs fall within an allowed range.
3. It routes each request, based on hostname, to an upstream MCP server, meaning one of the MCP servers in your private network.

In Compose and Helm, look for it under the name `mcp-proxy`.